A screenshot arrives in the team chat of a wedding-speech writing app: a Google page headed "Access blocked", with the code `admin_policy_enforced`. The sender had clicked **Open Claude Console** and has since cleared his cookies twice.

This is the page Google shows a person it has blocked from the Claude Console of Claude Models on Google Cloud (Anthropic managed). The error code varies, and `access_not_configured` is another one that can appear. The page can also carry a message from the administrator or offer a way to request access, so it is worth reading in full.

The fix belongs to the Google Workspace or Cloud Identity administrator. Google treats the Claude Console as a third-party app, and the administrator removes the block by allowing that app in the Google Admin console under **Security > Access and data control > API controls**. The change can take up to 24 hours to take effect.